Alma is an AI nutrition coach whose Claude marketplace listing defines its audience broadly. The listing says Alma is "Built for anyone serious about eating better," and it illustrates the range with three groups: everyday health optimizers, GLP-1 patients, and performance athletes. Alma can be added to Claude from that listing.